Before a Zoom bot can receive live audio, video, transcripts or chat, two things have to be in place: a webhook subscription to `meeting.rtms_started`, and deployed infrastructure for the bot itself. The partner-built Zoom plugin in anthropics/knowledge-work-plugins lists exactly these two items, in that order, as the setup phase of its RTMS pattern, Pattern 4 (REST API + RTMS), the bot-based approach to real-time media and events.